The longest time to answer an MCP elicitation request isn't the same in every Claude chat conversation. For the forms and links that a remote MCP server sends during a tool call on specification version 2026-07-28, it ranges from about 90 seconds to a little under four minutes. The way time is counted varies too. Some conversations set a limit for each answer, others set one on the whole tool call measured from its start, and some apply both limits.